**`events/stream` timeouts and liveness in MCP**

`events/stream` is a long-lived push request in the Model Context Protocol Events extension (SEP-3415, created 2026-10-05), and clients SHOULD NOT apply their default request timeout to it. The heartbeat is the liveness signal. After no message for three times the granted `heartbeatMs`, counted from `notifications/events/active`, a client SHOULD treat the stream as dead and reconnect with its cursor. On stdio, end of file on stdout reveals a dead server, so the heartbeat only advances the cursor and the server MAY grant a longer interval.